While testing a transcript viewer, Mei notices blank entries inside some user messages from a cloud-run Cowork session. She suspects her parser is dropping text.

The blanks may be intentional. Her data comes from the Claude Compliance API endpoint for remote sessions, which are Cowork sessions running in Anthropic-managed cloud environments:

```
GET /v1/compliance/apps/sessions/remote/{claude_remote_session_id}/messages
```

Claude's apps sometimes add notes for the assistant to a user's message without showing those notes to the user. Some of these notes are withheld from the transcript. When that happens, the `text` block is still returned, but it is empty and carries `added_as_context: true`. This applies only to some added notes; other added text is returned in full. Mei can check that flag on each empty block and label it as withheld context rather than treating it as a parsing bug.